Two failed removals landed in the log of a translation agency's project tool on the same afternoon, and the developer filed both under "nothing changed." Only one belonged there.

The tool calls Delete project in the Compliance API, which Claude Enterprise organizations reach with a Compliance Access Key holding `delete:compliance_user_data`. Both targets were claude.ai projects in the new projects experience. The first call returned 409 Conflict because one of the project's sessions blocked the delete, and that response leaves everything in place. The second returned 429. A 429, or a 503 with no error code, can come midway, when some of the project's sessions are already deleted.

The log needs two labels. A 409 from a blocking session is recorded as "untouched." A 429 or a 503 with no error code is recorded as "possibly partly deleted."